Create Skill Version is an endpoint of the Claude API that adds a new version to a skill. It is called with the HTTP method POST, and its path contains one parameter, `skill_id`, which identifies the skill that receives the new version.

```
POST /v1/skills/{skill_id}/versions
```

The caller replaces `{skill_id}` with the identifier of the skill. No `version` parameter appears in this path, which ends at the word `versions`.